**Claude is smart enough to figure out what I mean, so can't I drop the background from my prompt and save time?**

Only the background that isn't needed. A shorter prompt does help latency on the Claude API, since there are fewer tokens to process, and unnecessary details or redundant information are the right things to remove.

The assumption to drop is that Claude will fill in the rest. Claude lacks context on your use case, and if the instructions are unclear it might not make the inferences that you intended. Suppose a ticket-sorting prompt states the same rule twice and also defines your team's categories. Delete the duplicate rule and keep the definitions. Aim for a prompt that's concise and still conveys your intent clearly.